**Directing a Java client to Claude on Amazon Bedrock**

To make a Java `AnthropicClient` talk to Amazon Bedrock's `bedrock-runtime` endpoint, supply a backend while building it. Credentials are then found through the default AWS credential provider chain. US regional routing (CRIS) to Claude Opus 4.6 is requested afterwards, through the `us.` prefix in `.model(...)`.

```java
AnthropicClient client = AnthropicOkHttpClient.builder()
    .backend(BedrockBackend.fromEnv())
    .build();

var message = client.messages().create(
    MessageCreateParams.builder()
        .model("us.anthropic.claude-opus-4-6-v1") // Regional prefix
        .maxTokens(256)
        .addUserMessage("Hello, world")
        .build()
);
```

Models numbered 4.6 or lower need an SDK from before API version `2026-10-21`. The backend class to import is `com.anthropic.bedrock.backends.BedrockBackend`.